# Worked example: an accountant reviews several clients with Claude

Consider an accountant at a firm that uses Pennylane, the accounting and financial management platform, for its SME clients. She has added the Pennylane connector to Claude and wants to go over invoices and payments for three companies.

**Moving between clients.** Accounting-firm users of the connector can work across every client company in their portfolio. All three companies are in hers, so she can ask Claude about the first, then the second, then the third.

**Asking about records.** She begins with the first client's customer invoices and the payments received, then turns to what it was billed by suppliers. The connector has eight "list" tools, and their names line up with questions of this kind:

```
list_accounts
list_customer_invoices
list_customer_payments
list_customers
list_ledger_entry_lines
list_products
list_supplier_invoices
list_supplier_payments
```

Four of the eight name invoices or payments, split evenly between the customer side and the supplier side. The remaining four name accounts, customers, ledger entry lines and products. These tools are part of a set of 24, the other 16 being "get" tools.

**Reading the amounts.** Next she asks about the second client's income statement. The connector's listing states that figures are taken directly from Pennylane's ledger and computed server-side, with the result that Claude does not recalculate amounts itself. On that description, the amounts in the answer originate in the client's ledger.

**Reaching the limit.** Suppose she spots an invoice for the third client that needs correcting. The connector is read-only, so Claude cannot make the change through it.